**Troubleshooting strict tools in the Claude Messages API**

These entries cover requests whose tool definitions set `strict: true`, the flag that constrains Claude's tool input to the tool's JSON Schema. The limits are current as of October 2026.

**The request returns a 400 error, and the schema has ranges or lengths.** Search the schema for `minimum`, `maximum`, `minLength` and `maxLength`. Strict tool use supports none of these bounds. Remove them, describe each bound in the field's description, and test it in a validator function in your own code. In Python, Pydantic's `@field_validator` serves this purpose.

**The request returns a 400 error, and it forces a tool call.** A `tool_choice` of `any` or `tool` forces Claude to call a tool. Claude Opus 5.5, Claude Sonnet 5.5, Claude Fable 5.1 and Claude Mythos 5.1 reject those settings with a 400 error. On these four models, leave `tool_choice` at its default, `auto`.

**Each tool looks small, but you suspect the request is over a limit.** Strict limits are totals for the whole request, not allowances per tool. Count across all strict tools and compare:

| Item | Maximum per request |
|---|---|
| Strict tools | 20 |
| Optional parameters | 24 |
| Parameters using `anyOf` or a type array | 16 |

A nullable field such as Python's `str | None` generates the kind of parameter counted in the last row.

**Strict is on, yet the input doesn't match the schema.** Three causes are possible. Claude may have refused the request. The response may have been cut off at `max_tokens`. An `enum` or `const` string may have come back with capitalization that differs from the schema's.